**How advice from an advisor is labeled in a Managed Agents session**

No separate handler is needed to see an advisor consultation in Claude Managed Agents, since it emits the ordinary thread events that multiagent sessions use. What marks it is the name. Check `agent_name` when a lifecycle event arrives for a thread, and check `from_agent_name` on the event that delivers the advice. In both places a consultation carries the reserved value `anthropic.advisor`. Its thread terminates when the consultation ends. Managed Agents is in beta with the header `managed-agents-2026-04-01`.